Noor tracks what each delegated job did in her Python code-migration tool. The token figure looks far too small for a helper that edited dozens of files.

She is reading the `status: "completed"` output of Claude Code's `Agent` tool, from `UserMessage.tool_use_result` in the Python Agent SDK. Its `totalTokens` and `usage` come from the subagent's final API request, not the whole run.

Other fields describe the job: `agentId`, `agentType`, `prompt`, `totalDurationMs`, and `content`, a list of text blocks with optional `citations`. `totalToolUseCount` counts tool calls, excluding SubagentHandback calls. `toolStats`, which is nullable, aggregates the run's activity with counts such as `readCount`, `searchCount`, `bashCount`, `editFileCount`, `linesAdded` and `linesRemoved`.

`resolvedModel` names the model the subagent started on (Claude Code v2.1.174 or later). `modelsUsed` lists the models in order and is set only after a mid-run swap (v2.1.212 or later).